Pulling audit and activity data for a Claude Platform organization calls for attention to the key type. An administrator who already has a Console Admin API key (`sk-ant-admin...`) can use it for some of this work but not all of it, because that key covers only part of the interface. The interface that serves this data is the Compliance API.